Members of a sailing club approved `openid email offline_access` for its online logbook. A routine renewal job asks only for `openid`. The developer now fears that email access is gone for good, and also wonders whether a renewal could pick up members' names.

Signing in with Claude, a Beta Service, lets a refresh request send a narrower `scope`, and narrowing isn't permanent. A later refresh that omits `scope` receives every approved scope that is still turned on for the app, even after a narrower refresh. As long as `email` remains on, the logbook gets it back by leaving the parameter out.

Names are another matter. A refresh's `scope` may list only scopes that the person approved, and these members never approved `profile`, the scope that provides the name. The renewal job must not send it.